A 90% drop in costs and a latency reduction of up to 85% are the infrastructure results that Anthropic's case study reports for Notion. Simon Last, Notion's co-founder, said the change made Notion AI quicker and less expensive without giving up quality, which let the company offer customers a more responsive experience. The technique behind these numbers is prompt caching with Claude.